"If the script can't touch credentials or the network, how will the helpers reach our ledger?" The question comes from a developer whose bookkeeping assistant uses tools and credentials to reconcile hundreds of accounts on self-hosted Claude Managed Agents.

In dynamic workflows, a beta feature, an agent writes a script that starts many agents, and the server runs it in the background as a workflow run. The script and those agents do not share the same access. The script lives in the server's process, where an interpreter, which has no sandbox around it, blocks credentials and the network, among other things. The agents it starts run as threads of the same session. An agent that the script defines carries the tools, credentials and permission policies of the session's agent.

So the helpers can reach the ledger just as the bookkeeping agent can, under the same permission policies.